# Planning note: taking an EFS product to more than one platform

A company that offers Enterprise Frontier Safeguards (EFS) to its own customers (end customers) has to decide, for each platform it deploys on, where that traffic lives. The rule covers promptable and non-promptable offerings alike: end customers are served from somewhere other than the place the company uses internally.

| Where you run Claude | What serves your end customers |
|---|---|
| Default rule | An external organization, kept separate from your internal organization |
| Claude Models on Google Cloud (Google managed) | A separate project |
| Amazon Bedrock | A separate account |

**The boundary runs between internal and external use.** It does not run between kinds of offering. A promptable offering and a non-promptable offering may sit together in one external organization. The same holds for the two exceptions: one separate project on Claude Models on Google Cloud (Google managed), or one separate account on Amazon Bedrock, can hold both kinds. A plan that budgets a second organization only to keep the kinds apart is doing more than EFS asks.

**Non-promptable allowances don't automatically travel.** On Claude Platform, a non-promptable offering can serve all of its end customers and group them under one shared user profile, apart from those who store their own safety data and review their own Safety Cases. Those allowances are stated for Claude Platform. Before you create a single user profile for a non-promptable offering on a cloud platform, ask your account team which requirements apply there. Claude Platform on AWS counts as a cloud platform for this purpose, despite its name.